**A custom connection that passed yesterday and fails today**

An integration developer supports a connector that his company added to Claude Desktop for a vendor's service. After the app updated, the connector began failing validation, although nobody had touched its setup.

One change to check came in Claude Desktop v2.7032.0 (2026-09-22). For third-party (3P) deployments, that release removed a temporary vendor-specific exception from custom connector validation. The rule concerns OAuth authorization server metadata, the document in which a sign-in server describes itself and declares its issuer. Metadata that declares an issuer not matching the metadata URL fails validation again.

To diagnose the problem, he compares the issuer declared in the metadata with the metadata URL. If the two don't match, this rule explains the failure, and the metadata needs an issuer that matches its URL in order to satisfy the check.